The group scopes of an Enterprise Admin API key, `read:rbac_groups` and `write:rbac_groups`, operate on objects that no single linked organization owns. In Claude Enterprise, groups are the property of the parent organization, and the linked organizations beneath it share them. For that reason these two scopes can reach further than most, which act only on the organization where the key was created.